A repeat request to the Claude API usually mixes content that was cached earlier with content that is new, and only the first kind gets cheaper. Expecting the whole bill to fall by 90% would therefore be a mistake. Roughly 90% is an approximation for the cached part alone, and even there it is not universal, because each model has its own price for reading from the cache. These are the terms of the prompt caching discount, which TypeScript SDK users enable with `cache_control: { type: "ephemeral" }` on `client.messages.create`.